The `ads-budget-allocation` skill belongs to Ads Reporting & Optimization, a Claude marketplace plugin made by Automations.app. It is meant for cases where budget allocation recommendations are the primary task. Its instruction to Claude reads: "Use mature, comparable economics and business conversion value." Like the plugin's other skills, it is read-only.